**Both block options reach Claude Duet's mobile apps**

Whichever of the two block options a Team or Enterprise organization selects under Mobile app restriction, Block unmanaged apps or Block all mobile apps, work accounts are blocked in Claude for iOS and Claude for Android. The block extends to one more set of apps that the setting handles identically: Claude Duet's mobile apps. A current limitation is that new voice calls, dictation, and read aloud may remain usable in them.